# Location in custom Claude widgets: questions and answers

These answers apply to widgets that Claude for iOS makes on request for iPhone and iPad, in beta on the Pro, Max, and Ultra plans.

**Where can my location go?**
A widget that uses location can send it to Claude and to the sites you allowed, even while the Claude app is closed.

**How precise is it?**
By default it is rounded to about one kilometer. Turn on Exact location on the widget's page to give it your exact position.

**Why did a widget that doesn't use location ask for it?**
iOS asks for location access once for Claude widgets, and that request may appear on a widget that has no use for it.

**Can the widget keep up as I travel?**
Turn on Update when you move. iOS then asks to always allow location, and the widget can access your location in the background. The setting covers only that widget, except in Claude app versions before 1.261218, where it applies to all your location widgets. You can change the permission at any time in iOS Settings.

**How often does a widget normally load new data?**
iOS decides. Expect every 15 to 60 minutes for a widget you look at often. It may take longer at certain times of day, for example at night.

**How do I take location access back?**
Delete the widget, which is also how you take back access to websites. Turning off location for Claude in iOS Settings stops new location readings.